**Web search tool: no implementation to write**

Claude's built-in web search tool runs the whole search process automatically. This sets it apart from other tools in the Claude API, where the developer has to supply the implementation, meaning the code that does the tool's work. For web search, the developer's contribution is a simple schema that enables the tool. The organization must also have turned on the Web Search tool in the settings console beforehand.